Each run of an e-learning company's integration tests starts a fresh conversation with its quiz-writing agent, and the leftovers have been piling up. The developer wants the teardown step to remove the conversation that the test created, while leaving the agent itself in place.

In Claude Managed Agents that conversation is a session, and the Claude PHP SDK deletes it with one beta call that takes the session's ID:

```php
$session = $client->beta->sessions->create(
    agent: $agent->id,
    environmentID: $environment->id,
    asyncTools: ['type' => 'enabled'],
);

// ... test body ...

$client->beta->sessions->delete($session->id);
```

The agent is a separate, persistent object that is created once and referenced by ID. The test suite stores that agent ID, passes it to every `sessions->create()` call, and hands `sessions->delete()` only the ID of the session it is finished with.